A connection delivering one byte at a time defeats the timeouts of common Python HTTP libraries. `httpx.Timeout(n)` and the `requests` setting `timeout=(c, r)` measure the wait for each chunk and start over whenever a byte arrives, so a trickling response can block with no end. Clients that read Claude Managed Agents events with their own HTTP code are exposed to this. The better choice is the SDK, which provides `sessions.events.stream()` and `sessions.events.list()` for receiving a session's events.